**Why a bare browser toolset entry offers 27 members**

A Messages API request that declares `browser_toolset_20260801` with no configuration gives Claude 27 member tools. Four others stay off: `read_console`, `read_network`, `javascript_exec` and `file_upload`, known as the optional members of the browser use tool. The difference comes from one per-member field, which starts as `false` on those four and as `true` on everything else. The field is called `enabled`, it lives in `configs` under each member's name, and its value determines whether Claude is offered that member.